An event planning firm gives Claude tools for reserving venues. One planner reports reading an opening paragraph of a reply and then getting an error instead of a booking. The developer wonders whether the firm's screening service misfired halfway.

This is how a deny on a tool call frame works in Inference hooks, available only to Claude Enterprise organizations. A tool call frame asks the firm's AI security server to rule on tool calls, with the same verdict body and rules as a prompt. `allow` lets the calls run and the response continue. `deny` stops all of them and ends the response with the same error as a denied prompt, `deny_reason` included. Text delivered before the first tool call isn't taken back, so the paragraph stayed.

```json
{"action": "deny", "deny_reason": "Venue bookings are paused this week."}
```